A hotel chain on Claude Enterprise has one developer, a full backlog and a nightly job that calls `cost_report` and `user_cost_report`. Seeing these described as legacy, she wonders whether she must drop other work and request new credentials.

Neither is necessary. All four Claude Enterprise Analytics API report endpoints under `/v1/organizations/analytics/` (`usage_report`, `cost_report`, `user_usage_report` and `user_cost_report`) are legacy but remain supported, so the job can keep running. When she chooses to move to the Usage and Cost Analytics API, at `/analytics/usage` and `/analytics/cost`, her existing key still works. The single new header marks the beta:

```
anthropic-beta: analytics-usage-cost-2026-08-24
```

The SDK sends that header for her. Some parameters and the response shape do change, so the move still needs code edits.